A neuroscientist is moving into a disease area she has never studied. A short answer to a single question will not orient her; she wants a full, organized document that lays out the field.

Falcon, one of FutureHouse's four Claude-powered agents, is designed for deeper analysis and report generation. It has access to several specialized scientific databases, OpenTargets among them, and it can produce comprehensive structured documents. Anthropic's case study on FutureHouse says that when researchers need a thorough literature review or a high-level synthesis, Falcon delivers complete reports with abstracts and conclusions. The case study calls this particularly valuable for researchers exploring new domains, which is the neuroscientist's position. FutureHouse's Crow agent, by contrast, is the one that specializes in precise answers to specific questions.